The two-level hierarchy of Claude in Microsoft Foundry puts resources on top and deployments underneath. A resource holds the security and billing configuration. A deployment is an instance of a Claude model, and it is the thing an API request actually calls. One resource can contain a single Claude deployment or several, and the resource has to be created before any of them.